Granting a caller access to one tenant's workspace, or denying it another's, is done by writing an IAM policy that names the workspace in question. That matters when workspaces are used to keep each tenant's custom Agent Skills separate, as uploaded Skills are shared across their whole workspace. This per-workspace IAM control is how access works on Claude Platform on AWS, where AWS IAM governs workspaces.